"This invitation isn't available" or "Page not found" can appear when a colleague opens a Claude artifact while signed in to the wrong place, such as a personal account or an organization outside the shared parent organization. The remedy is to switch to an organization under that parent, using the invited address. If they then can't comment, edit, or open a doc or sheet, Artifacts needs to be on in their own organization. These rules apply to invitations between organizations under one parent, in beta on Enterprise plans.